**Research Phase in the Debate Practice Simulator: what happens there?**

Two things are produced in the Research Phase of the Debate Practice Simulator, the React artifact (interactive tool) that Claude creates in Claude Academy's debate practice example. First, Claude generates a research brief that analyzes the 3 strongest opposing arguments, with evidence. Second, it creates an opponent persona that holds the opposing view. The Research Phase is the first of the simulator's three phases, followed by the Practice Interface and the Analysis Phase, and the research brief is displayed in the Analysis Phase as well.